The 3-statement-model skill, included in Anthropic's model-builder plugin in anthropics/financial-services, gives Claude four quality checks for supporting schedules, the schedules that link to a model's main statements. Opening balances equal prior period closing balances. Roll-forward logic is complete, following Beginning + Additions - Deductions = Ending. Schedule totals tie to main statement line items. Assumptions used in the calculations match the Assumptions tab.